**Where to follow a connector after submitting it to the Claude directory**

After sending a connector to the Claude directory, an author typically has three ongoing jobs: checking how review is going, seeing whether the published server is reliable and being used, and updating the listing. All three happen in one place. Organizations that submit a connector receive a submissions dashboard in the developer portal for these tasks, and its address is claude.ai/directory/manage.